A search request meant to work on both real Glean and Glean-compatible backends needs one field even when facets are of no interest to the caller. Glean itself demands a cap on how many facet buckets come back, while a backend that ignores facets suffers no harm from receiving that cap. The enterprise-search skill's instruction is therefore "Always include it". The field is `facetBucketSize`, placed inside `requestOptions` in the body sent to `/rest/api/v1/search`:

```json
"requestOptions": {
  "facetBucketSize": 10
}
```